**How the RAG cookbook's LLM judge grades**

The LLM judge in the July 2024 Claude Cookbook guide on Retrieval Augmented Generation (RAG), Claude 3.5 Sonnet in the recorded run, grades on substance. It compares the pipeline's Generated Answer with a reference Correct Answer. A shorter Generated Answer is marked correct when three conditions hold: it contains the same essential information, it does not contradict the reference, and nothing critical is missing. Supplementary details in the Correct Answer can be absent without costing the grade.